**Can I cap what individual people spend on Claude Enterprise from a script, and get monthly cost breakdowns from the same place?**

You can do the first half with the Spend Limits API. It lets an admin put a spend limit on each Claude Enterprise member, check which level a member's limit is inherited from, and go through members' requests for a higher limit, approving or denying each one.

Cost breakdowns live elsewhere. If you want usage and cost reported per user or grouped into time buckets, call the Analytics APIs or the Usage and Cost Analytics API. The Spend Limits API does show each member's spend so far in the current period, which helps when you set a limit or judge a request, but reporting belongs to the analytics endpoints.